**Looking at another session in VS Code without stopping Claude**

A person using Claude Code in a VS Code editor tab can open a different session while Claude is busy, then close it, and the running work continues. This came with the release of December 21, 2026, version 2.1.354. The picked session was given a tab of its own during active work, and the feature that changed was Session history, as used from an editor tab.